**Five mistaken assumptions about Claude Enterprise MCP tunnel Helm values**

**"A route URL can end in the server's path."** An internal URL stops at the port: `scheme://host:port`. `http://10.0.12.7:9000` is valid, and adding a path to it is not. The route's name has its own limits, namely lowercase letters, digits, and hyphens, so `Docs_API` would have to become something like `docs-api`. An `https://` URL also requires `include_system_cas` or a mounted `ca_file` in the proxy settings.

**"`HTTPS_PROXY` should hold an `https://` address."** On a network with a forward proxy, the setup component and the tunnel client read its address from `HTTPS_PROXY`, and that address begins with `http://`.

**"The proxy variables come as a set."** `HTTP_PROXY` must stay unset. `NO_PROXY` is unnecessary, since the forward proxy carries connections to Anthropic and nothing else.

**"`networkPolicy.egress.anthropic` doesn't change behind a forward proxy."** With a forward proxy and the chart's egress policy together, that key holds the forward proxy's IP ranges and port:

```yaml
networkPolicy:
  egress:
    enabled: true
    anthropic: {port: 3128, cidrs: [10.20.0.15/32]}
```

If you aren't using the egress policy, omit `networkPolicy` from the forward proxy values altogether.

**"A second install can keep every default."** An additional install of an existing tunnel repeats the tunnel ID, domain, and routes, but it must also set `gateway.replicaCount`. The default is 2, each pod runs a tunnel client, and all installs of the tunnel combined may run three tunnel clients at most. Two installs left at the default would total four.